A systems administrator at a design agency changed the label of a shared tool server on Monday. By Tuesday, designers complain that they have to redo their settings. A colleague then suggests handing the freed-up label to a new, unrelated server.

In Claude Desktop on 3P (third-party), these servers are entries in the `managedMcpServers` managed-configuration key, each with a unique `name`. A rename makes users' choices start over, but it can be reversed: giving the entry its old name back restores users' choices and tool permissions.

The colleague's idea should be dropped. An old name should not be reused for a different server, because the new server can inherit choices that users made for the old one. The administrator either restores the original `name` on the original entry or retires it, and gives the new server a name that has not been used before.